**Why a lower effort level ended workflow orchestration on older Claude Code versions**

On Claude Code versions earlier than v2.1.284, choosing any effort level other than `xhigh` stopped Claude's orchestration of dynamic workflows, and the feature couldn't be used at all where effort was capped under `xhigh`. Enabling it also moved the session to `xhigh`. All three behaviors belonged to the older form of ultracode, which since v2.1.284 can stay on at other effort levels.